**Hi all, slightly puzzled. Our Claude Managed Agents config for Amazon Bedrock names no policy for either the built-in tools or our MCP server. Do the two get different defaults there?**

On Amazon Bedrock they get the same treatment. An agent toolset or an MCP toolset that arrives in a request with no permission policy is assigned `auto`. Under `auto`, the server determines for each call whether to allow it, deny it or ask you. If `auto` isn't available, the fallback is `always_ask`, and every call waits for your approval.

The split you may be remembering is the general API default, where the agent toolset defaults to `always_allow` and MCP toolsets default to `always_ask`. Both Bedrock outcomes can produce calls that need a `user.tool_confirmation`, so have your client ready to send one. Permission policies are in beta on Amazon Bedrock.